A finance analyst at a holding group, Lena, exports Claude spending every month and adds up the rows by hand to get a total for each parent company. The export tool is written in C#, and its maintainer also wants to try two newer models that the pinned package does not list.

Both needs point to version 13.7.0 (2026-11-09) of the Anthropic C# SDK. That release added parent organization filtering and grouping to the usage and cost reports, so the tool can request figures already grouped or narrowed by parent organization. It also added the models `claude-fable-5-2` and `claude-mythos-5-2`.

One more addition in 13.7.0 concerns notifications: the `user_profile.program_status_updated` webhook event. Organization webhook endpoints accept this event as of the same release. Upgrading the `Anthropic` package to 13.7.0 or later brings in all of these.